The trial results in the README of Anthropic's code-modernization plugin for Claude Code come from running its commands headlessly on public codebases while the plugin was being built. Where a person had to decide, such as approving a plan or accepting a difference, the tester played that person. The README says to read the numbers as typical, not exact, because a second run can differ: the osCommerce security scan found 48 confirmed findings and then 52. Some runs stopped early because the test machine refused to run freshly compiled programs and its package index refused installs; the plugin said so and did not work around them.